**Is it true that someone at Cogent singled out long, multi-tool investigations as Claude's strongest area?**

That's correct. Anirudh Ravula, Head of AI at the cybersecurity startup Cogent, is quoted in the Cogent case study on claude.com: "Claude consistently performed best on complex, agentic workflows, especially multi-step investigations requiring policy adherence and sustained reasoning across multiple tools." The remark is his assessment, given in the context of Cogent's evaluation of multiple model providers on internal security-focused benchmarks. That evaluation led the company to put Claude Opus and Haiku models into production for its vulnerability agents.